**Why a threaded request doesn't go straight to the fallback model**

After a fallback model answers on the Claude API, later requests in that conversation that set `fallbacks` normally reach it directly, a shortcut called sticky routing. Requests that continue a message thread are the exception, since they never trigger the shortcut or benefit from it. A fallback model might also be passed over entirely when the request is on a thread. Both behaviors belong to server-side fallback, which is in beta.